**Every time Anthropic ships a new model I end up guessing whether to switch. Does Code with Claude have a session on choosing between models, or is it only about what's new?**

Yes, Anthropic's Code with Claude has a session on picking the right model, and it addresses that decision. It covers hands-on techniques for testing models and comparing them against your own use case, meaning the specific work you need a model to do. The stated aim is that developers can make a confident call each time a new release ships. Because the session is framed around every new release, the testing and comparison techniques are meant to be applied again whenever another model comes out.